Workshop participants who want their Minecraft agent to know more in Agent Battle, Anthropic's Claude Managed Agents demo, have two places to add it: the `AGENT['system']` prompt, where strategy can be written directly, or the skill file itself. Attaching a skill puts its facts into the agent's context, and the one supplied to demonstrate this was kept small on purpose. It is the `mining` skill, at agent-battle/skills/mining/SKILL.md in the anthropics/cwc-workshops repository.